**We walked the `artifacts` array on every chat message and still have no Claude Docs documents. Where are they?**

They have their own listing. In the Compliance API, available to Claude Enterprise organizations, Claude Docs documents come from List code artifacts, where you can recognize them by `artifact_type` set to `claude_docs`. Each document has an empty `versions` list and a `published_version_id` of `null`, so there is no version ID to pass anywhere. Use the artifact ID to request the document's current text:

```
GET /v1/compliance/apps/code/artifacts/{artifact_id}/content?multi_file_format=zip
```

Downloading Claude Docs through the Compliance API is in beta. Authenticate with a Compliance Access Key that has the `read:compliance_user_data` scope.